One last check comes before the Abo Fles plugin's end-of-task receipt: the plan, the diff, and the Verify and reviewer replies are set against each other, and the verdict is PASS or FAIL with evidence. The agent doing this has read-only status. The Claude marketplace listing places it on side Approve, in the Fable workflow, under the name `abofles-approver`.